**Seeing how an organization uses Claude**

Before a quarterly budget review, the operations lead at an architecture firm emails all forty staff members and asks each to report how much they have been using Claude. Half reply with guesses. He also wants a record of the multi-step tasks people run, in a form he can take outside the app.

Two features serve someone who manages an organization on Claude. Usage analytics, offered on Team and Enterprise plans, show usage across the organization's members, which replaces the email survey. The support article "View usage analytics" covers them. Monitoring is the route for exporting activity from Claude Cowork, which handles multi-step work such as reports, spreadsheets, and presentations.

For a single person's own consumption, the place to look is different: each member checks **Settings > Usage** at claude.ai/settings/usage.